Month-end reconciliation across a multi-hour close is the task Anthropic's financial industry guide picks to show how financial services firms run agents programmatically. In that example, the work is handled by a Valuation Reviewer agent. The firm builds such an agent and Anthropic runs it as a cloud service, through the suite of APIs known as Claude Managed Agents.